A freelance consultant with little patience for tutoring software worries about three things: an opening sermon, a refusal to touch the code until he passes a quiz, and an assistant that races through the whole exercise.

All three appear in the "Don't" list of the `.claude/CLAUDE.md` for the StockPilot workshop, in the `agent-decomposition` folder of anthropics/cwc-workshops. Claude Code is told not to lecture before the learner has asked anything. It is told not to refuse edits to "make them learn," a rule the file sums up as "Explain-then-do, not gate." It is also told not to do all four cycles in one turn if the learner only asked for cycle 1.

A request from the consultant for the first cycle should therefore get an explanation, the edit for that cycle, and none of the later three.